Oluwaseun maintains a nightly job that reports each day's Claude token usage. Out of habit from other systems, he ends every window at 23:59:59 and wonders whether the final second of traffic goes missing between one day and the next.

The Claude API's beta endpoint `GET /v1/organizations/analytics/usage` handles this case. A `starting_at` or `ending_at` value in the last second of a minute, such as 23:59:59, counts as the start of the next minute. His `ending_at=2026-03-10T23:59:59Z` is therefore treated as `2026-03-11T00:00:00Z`. Because `starting_at` is inclusive and `ending_at` is exclusive, he can write midnight directly and get the same window:

```
GET /v1/organizations/analytics/usage?starting_at=2026-03-10T00:00:00Z&ending_at=2026-03-11T00:00:00Z
```

The same rule shifts a start time: 08:59:59 counts as 09:00:00. Requests need a `read:analytics` API key or an Admin API key, and organizations with HIPAA readiness enabled receive a 400.